A plot or report that Claude creates while using the Anthropic API's code execution tool stays in the Docker container where the code ran. Retrieving it means downloading it through the Files API, and that download needs the file's ID. To find the ID, a developer looks through the response for blocks marked like this:

```
type: "bash_code_execution_output"
```